Answer Seeking Question is Strategy 3 of Problem Inversion Strategies, a reference in the scientific-problem-selection skill of Anthropic's Bio-Research plugin. It suits end-of-project challenges of interpretation, framing or application. The situation it handles is one where the data gave an answer, but not to the question originally asked. The reference labels "This doesn't answer my question" the wrong mindset and "What interesting question does this answer?" the right one.